`mcp-publisher publish` is the command that sends a Model Context Protocol (MCP) server's `server.json` metadata file to the MCP Registry. It belongs to the official `mcp-publisher` CLI tool and runs last, once `server.json` exists and the publisher has authenticated. A GitHub-based sequence looks like this, with the generated template edited as needed after the first command:

```bash
mcp-publisher init
mcp-publisher login github
mcp-publisher publish
```

The MCP Registry is currently in preview, so breaking changes or data resets may occur before general availability.